An empty `/tmp`, a background command that is no longer running, and missing memory store changes that hadn't been saved all point to one event in self-hosted Claude Managed Agents on Docker Compose or Kubernetes. Meanwhile `/workspace` is intact, down to files left by a tool call that was cut off. This mix of kept and lost work is what follows when a sandbox reaches the 1-hour limit and the turn resumes in a new one.